Contenta Converter is a plugin listed in the Claude marketplace. It lets an AI agent use the Contenta Converter image program on a Windows PC. The plugin runs locally, meaning on the user's own computer, and it works on the user's own files. Its marketplace listing states this as "Runs locally on your files" and marks the included Contenta Converter component with the label "Runs on your computer".